**A locked-down container that cannot reach the weather service**

An irrigation scheduling company runs Claude's scripts in its own container with outbound network access disabled. One of the functions that the scripts use needs a forecast from an outside service, and the call cannot leave the container.

This design is self-managed sandboxed execution, a way to implement programmatic tool calling (Claude calling tools from code) on a developer's own infrastructure. From Claude's perspective it matches client-side direct execution: Claude gets a code execution tool and a description of the available functions. The difference is that the code runs in a sandboxed container with security restrictions, such as no network egress.

Tools that require external resources therefore need a protocol for running tool calls outside the sandbox. The company has to build a path that carries the forecast request out of the container, runs it there and passes the result back.